**Q: Starting a Zoom Team Chat app from an empty folder here. How do Zoom's sample apps usually organize their files?**

The Zoom plugin's Team Chat samples reference gives a common layout. `routes/` holds `webhook.js` for webhook handlers and, if needed, `oauth.js` for OAuth flows. `utils/` contains the Zoom API wrappers, token management and input validation. The `models/` and `views/` folders, for database models and frontend templates, are included if applicable. At the top level sit `server.js` (the Express app), `.env.example` and `package.json`.

```
sample-app/
├── routes/
│   ├── webhook.js           # Webhook handlers
│   └── oauth.js             # OAuth flows (if needed)
├── utils/
│   ├── zoom-api.js          # Zoom API wrappers
│   ├── auth.js              # Token management
│   └── validation.js        # Input validation
├── models/                  # Database models (if applicable)
├── views/                   # Frontend templates (if applicable)
├── server.js                # Express app
├── .env.example
└── package.json
```